Validation code in a crop-insurance quoting tool rejects any model name containing `@`, `.` or `:`, since the Claude API ID `claude-opus-4-5-20251101` has none of them. The check blocks the team as soon as they add Amazon Bedrock and Google Cloud targets for Claude Opus 4.5.

Two platforms name this model in a format of their own:

```
Claude Models on Google Cloud (Google managed)
claude-opus-4-5@20251101

Amazon Bedrock (bedrock-runtime)
global.anthropic.claude-opus-4-5-20251101-v1:0
```

The Google managed ID puts an `@` before the date. The Bedrock ID adds a `global.anthropic.` prefix and a `-v1:0` suffix. On Amazon Bedrock, Claude Opus 4.5 sits on the `bedrock-runtime` endpoint, which means the InvokeModel and Converse APIs.

The validator should accept both strings exactly as written. Because Claude Opus 4.5 is deprecated and retires on January 22, 2027, the same change request should schedule the move to Claude Opus 5.6.